An architecture firm is moving floors, and Yusuf, its IT technician, has to register new conferencing hardware, regroup some units and retire others. Searching the docs for "assignGroup" returns nothing.

The search fails because the operation ID is spelled `assginGroup` in the Devices table of the partner-built Zoom plugin's Meetings reference (Anthropic's anthropics/knowledge-work-plugins repository). It belongs to `PATCH /devices/{deviceId}/assign_group`, the Zoom Meetings API call that assigns a device to a group. A similar path, `PATCH /devices/{deviceId}/assignment`, changes device association.

The rest of Yusuf's move uses these calls:

```
GET    /devices
POST   /devices
GET    /devices/groups
GET    /devices/{deviceId}
PATCH  /devices/{deviceId}
DELETE /devices/{deviceId}
```

`GET /devices` lists devices, `POST /devices` adds a new one, and `GET /devices/groups` gets ZDM group info. On `/devices/{deviceId}`, GET gets the device detail, PATCH changes the device and DELETE deletes it.